Filling in a web form through the browser toolset of Anthropic's beta Messages API means setting values on inputs, textareas, selects and checkboxes. A boolean is what a checkbox expects, while a select can be set by an option value or by text. All four element kinds are handled by a single tool, `form_input`, whose input type is `BetaBrowserFormInputInput`.